A remote-desktop bridge that a developer built for a bowling alley's league software cannot yet produce magnified views of the screen. Her workaround is a prompt line begging Claude Opus 5.6 never to ask for one.

Computer use offers a setting for this. Its current form, the computer toolset, bundles 17 member tools, such as `screenshot`, `left_click` and `type`. All 17 are on by default, and `zoom` is among them, so nothing has to be enabled by hand. Turning a member off takes the optional `configs` map on the toolset entry:

```json
{"type": "computer_toolset_20260801", "configs": {"zoom": {"enabled": false}}}
```

The other 16 members stay available. Once her bridge supports magnified views, removing `configs` restores the default. The toolset is generally available and needs no beta header.